At startup, a self-hosted Claude Managed Agents server demands an SMTP host, a sender and a recipient list (`mail.host`, `mail.from` and `mail.recipients`) whenever some `mail` setting has been given a value. A port counts as such a setting, and so does a username or any one of the three required values. Exactly one doesn't count: the SMTP password, supplied through the environment as `CMA_MAIL__PASSWORD`. A password without `mail.username` still leaves the server unable to send email, and it can block startup in some cases.